The `messages` array of a Claude Haiku 5.5 request has to close with a user turn. Closing it with an assistant message, known as assistant message prefill, returns an error from the Claude API. The same request should also carry none of the sampling parameters, which are `temperature`, `top_p`, and `top_k`, since including them can return an error. Both rules are breaking changes relative to Claude Haiku 4.5, so ported requests need to be checked for each one.